**Finding a local server's own diagnostics**

Fatima wrote a small MCP server that runs as a local process and looks up bus timetables. One tool misbehaves, and she cannot find the messages that her code writes, so she has started sending them to a temporary file.

The Console tab of the MCP Inspector web client shows the `stderr` of the connected stdio server process, which is where most stdio servers put their own diagnostics. She starts the Inspector with her server as an ad-hoc stdio server:

```bash
npx @modelcontextprotocol/inspector node build/index.js
```

She then opens the printed URL, calls the tool, and reads the output in **Console**. Entries can be cleared or exported. The tab is tied to a stdio server's process. For SSE and Streamable HTTP servers, the Network tab shows the HTTP layer, and the Protocol tab shows the JSON-RPC transcript.